"System prompt" and "system card" sound alike, but for Claude Sonnet 5.5 they name separate documents. The system prompt page, https://platform.claude.com/docs/en/release-notes/system-prompts/claude-sonnet-5-5, shows the prompt that Claude Sonnet 5.5 uses on claude.ai and the Claude apps. The system card, https://www.anthropic.com/document/claude-sonnet-5-5-system-card, deals with a different subject: safety evaluations and deployment decisions for the model.